**Claude Opus 4.8 under Azure-hosted Foundry**

Claude Opus 4.8 supports adaptive thinking through the Messages API on Microsoft Foundry (hosted on Azure), and no other 4.x-generation model shares that listing. Adaptive thinking is the mode in which Claude weighs each input and decides whether reasoning would improve the answer. Claude Opus 4.7, Claude Opus 4.6, and Claude Sonnet 4.6 are absent from the Azure-hosted list, although all three appear for Microsoft Foundry (hosted on Anthropic).